A leaderboard and a timeline need different row shapes from the same cost endpoint. For a ranking of Claude Enterprise members by month-to-date spend, you want a single row per person, sorted with the largest spend on top by default. For a trend, you want each person's cost broken into days, with `starting_at` on every row telling which day it covers. Only days with usage get a row. With `group_by=["actor"]` on the Usage and Cost Analytics API, the switch is `time_bucket_width`: omit it for the ranking and pass `time_bucket_width="1d"` for the trend.